A parking-permit kiosk bot switches to a backup set of credentials whenever its main deployment restarts. Right after each switch, the check for prompt changes reports that it cannot find the earlier message.

Cache diagnostics on the Messages API looks up the earlier request by `previous_message_id`, and that request must have run in the same organization and workspace. If it ran elsewhere, the result is `previous_message_not_found`, which does not indicate that the prompt changed.

The way to confirm a shared workspace depends on the platform:

- **Claude API:** compare the `anthropic-workspace-id` response header on the two responses.
- **Claude Models on Google Cloud (Anthropic managed):** compare the workspace ID in the two request URLs.

Differing values explain the result. If they match, consider the other typical causes: the earlier request lacked the `diagnostics` object, or too much time has passed since it was sent.